**A customer asks where the load is**

Marcus works the dispatch desk at a freight carrier. A customer is calling about a late shipment, one driver seems to be stuck at a warehouse, and Marcus wonders which other truck is close by.

For a carrier that uses Samsara, the Samsara MCP plugin puts these questions within reach of Claude. The plugin's marketplace listing says users can follow dispatch and routes, nearby assets, travel time, shipments, detention and dwell. Claude draws on live data from the user's Samsara account instead of exports.

Marcus could ask Claude about the shipment and its route, then about detention and dwell for the delayed truck. To consider a backup, he could ask about nearby assets and travel time. His access through the plugin follows his Samsara role-based permissions.